Before approving a new workload, a cluster administrator at a logistics company asks whether it will be able to start or kill pods in the namespace under its own identity. The workload is `cma-dispatcher`, which runs once per CMA environment per Kubernetes namespace and gives each session its own sandbox pod through Kubernetes Agent Sandbox. The team plans to run it with `-claim-mode sandbox_claim`, the claim path.

For that path, the namespaced Role holds three verbs on `pods` in the core API group, which is written as an empty string:

| API group | resource | verbs |
|---|---|---|
| `""` | `pods` | get, list, watch |

The Role lists no create, delete or patch on pods. The dispatcher works through other objects instead: it creates a SandboxClaim for a session, and deleting that claim takes the running pod with it. The `watch` verb on `pods` is how it sees that a pod's worker has exited.